"Won't a bigger limit mean a bigger bill?" asks the founder of a school-timetabling startup. Her developer wants more headroom for a Claude API agent that rebuilds a district's whole schedule over many steps.

It won't by itself: billing covers the tokens that Claude generates, not the size of `max_tokens`, the cap on one response. A reply of 900 tokens is charged as 900 tokens under a cap of 64,000.

For agentic work, 64,000 is the recommended value. When a single cut-off attempt is costly, as with a long schedule rebuild that would have to be redone, the value to use is 128,000, which is the maximum. Responses of either size should be streamed, and one that ends with `stop_reason: max_tokens` counts as a failure.